**Q: Is the first page of the initiating-coverage report just a cover that Claude can design however it likes?**

No, Page 1 has to follow an exact institutional format. The Task 5 (Report Assembly) reference of the initiating-coverage skill, in Anthropic's anthropics/financial-services repository, calls for an "INITIATING COVERAGE" header, a rating box, analyst info, a chart, bullets and a table. The bullets need bold headers plus specific data. Skipping the Page 1 format and writing generic bullets are both listed as pitfalls, and a properly formatted Page 1 is one of the report's success criteria.